The trade secret mode of the infringement-triage skill, part of the ip-legal plugin in Anthropic's claude-for-legal repository, organizes its output into three flag groups: secrecy, measures and misappropriation. Each group shows what cuts each way rather than reaching a finding. The output also includes routing according to posture, which in this skill means whether the party is the senior side or the accused side.